The agent loop of a machine shop's quoting assistant, running `claude-opus-5-6`, was written for a single outcome: after a slow toolpath calculation is reported as started, the code expects a `wait` call. One afternoon Claude replies with plain text, and the loop crashes.

Under async tools on the Claude Messages API, a `tool_result` with `status: "running"` can draw three kinds of response, and the loop needs a branch for each:

- Claude calls `wait`, the declared wait tool, because nothing is left to do or say. The application leaves that call unanswered until the calculation finishes.
- Claude has other work and calls other tools. The application answers them as usual, and the finished calculation goes in the next message it sends.
- Claude tells the user something and ends its turn with no tool call. This is normal, and the result goes in a new `user` message once it is ready.